# Errata for a team wiki entry on mid-conversation system messages

The wiki entry covers mid-conversation system messages, which are `role: "system"` messages placed inside the `messages` array of a Claude Messages API request so that an instruction starts applying partway through without changing the cached prefix. Four statements in it were wrong and have been replaced.

**1. Struck:** "Amazon Bedrock (bedrock-runtime) supports thirteen models."

The count is twelve. They are Claude Haiku 5.5; Claude Sonnet 5.5 and 5.6; Claude Opus 4.8, 5, 5.5 and 5.6; Claude Mythos 5.1 and 5.2; and Claude Fable 5, 5.1 and 5.2. Every one of them is reached through InvokeModel, because Converse does not carry the feature.

**2. Struck:** "Microsoft Foundry (hosted on Azure) has all four Opus versions."

It has three for this feature: Claude Opus 4.8, Claude Opus 5 and Claude Opus 5.5. Claude Opus 5.6 is left off. The remainder of that Messages API list is Claude Sonnet 5.6, Claude Sonnet 5.5 and Claude Haiku 5.5.

**3. Struck:** "Claude Mythos models work with the feature on every platform."

Claude Platform on AWS names no Mythos model, neither in its Messages API list nor in its Managed Agents list. Microsoft Foundry (hosted on Azure) names none either. An application built around a Mythos model has to look elsewhere, for example at Claude Mythos 5.2 or 5.1 through InvokeModel on bedrock-runtime.

**4. Struck:** "A system message inside `messages` disqualifies the request from zero data retention (ZDR)."

Requests to `/v1/messages` that contain `role: "system"` messages are ZDR eligible. The opposite overstatement, that eligibility is unconditional, is also wrong: restrictions apply to the models designated as Covered Models.